**Building an invoice-field extraction pipeline on the Claude API. Will the literal streak in Claude Opus 4.8 hurt or help me here?**

It should help. Because Claude Opus 4.8 interprets prompts literally and explicitly, you get precision and less thrash. It generally performs better in three settings: API use cases with carefully tuned prompts, structured extraction, and pipelines where predictable behavior matters. Pulling fields from invoices in an automated pipeline matches those well.

The trade-off is that Claude Opus 4.8 does not infer requests you left out, and it does not carry an instruction from one item over to another by itself. This is especially so at lower effort levels. List every field you need, and say outright when a rule covers all line items or all documents.